The Acme Corporation customer support bot is the sample prompt template in the Claude Cookbook recipe "Generate synthetic test data for your prompt template", a Python notebook. It has two variables, which are placeholders in double curly brackets: `{{DOCUMENTS}}` holds an FAQ of Acme's policies, and `{{QUESTION}}` holds the customer's query. The template asks Claude to answer with details from the policies, and you replace it with your own.

```python
prompt_template = """You are a customer support bot for Acme Corporation.
Here is an FAQ with Acme's relevant policies:
<documents>
{{DOCUMENTS}}
</documents>
Please respond to this customer support question using details from the policies:
<question>
{{QUESTION}}
</question>"""
```